Every Monday, a car-wash chain's agent should compile last week's sales into a report. The developer sketching the design has a box labeled "job," another labeled "execution," and no idea what the platform calls one Monday's work.

Claude Managed Agents calls each run of an agent a session. This Monday's report is one session and next Monday's is another. Both draw on the same two reusable pieces: the agent config (tools, skills, model, system prompt) and the environment config (the sandbox).

The session matters for two practical reasons. Anthropic provisions a sandboxed container per session for the agent's tools, except with a `self_hosted` environment, where they execute on the developer's own worker. Credentials also bind at session setup, through `sessions.create()`.